Showing Claude's progress updates, its brief status notes between tool calls, requires the `thinking-display-updates-2026-08-18` beta. With Claude Sonnet 5.5 or 5.6, Opus 5.5 or 5.6, Fable 5, 5.1 or 5.2, or Mythos 5.1 or 5.2 on Amazon Bedrock (bedrock-runtime), that string travels in the body of the request. The field that holds it is the `anthropic_beta` array.

```json
{"anthropic_beta": ["thinking-display-updates-2026-08-18"]}
```